Deleting a message batch in Claude's Message Batches API uses this endpoint, where `batch_id` identifies the batch:

```http
DELETE /v1/messages/batches/{batch_id}
```

A message batch is a set of Messages requests processed asynchronously, and it can be deleted at any time once processing is over. A batch that is still in progress needs an extra step, which is to cancel it before deleting it. Cancellation might not take effect immediately.